**Q: I copied `values.yaml` unchanged from our first cluster to a new one so both serve the same Claude Enterprise MCP tunnel. Anything wrong with identical files?**

A: The replica count is the problem. Keeping the tunnel ID, domain, and routes the same is right for another install of an existing tunnel. However, all installs together should have at most three tunnel clients, and every pod runs one. `gateway.replicaCount` in the Helm chart is 2 by default, so two installs at the default add up to four.

Add a count that keeps the total within three. If the first cluster stays at 2, the new one gets 1:

```yaml
gateway:
  replicaCount: 1
```

Put it under the `gateway` key that already holds your routes.